**I assume I can check a Macaly Cloud project before it goes live and change it afterward. Can I also use my own domain?**

Both assumptions hold, and a custom domain is supported too. With Macaly Cloud, a plugin for Claude, you can preview your work as you build, publish it online, and connect your own domain. Publishing does not freeze the project. When you come back later, you have two ways to keep working: update the existing project through Claude, or continue in Macaly's visual editor.